Port 4318 is the only one open on the trace-collecting server that a veterinary appointment-reminder service set up last year with stock settings. Now the team wants Claude's request traces to go to the same server.

That server runs an OpenTelemetry Collector, and Claude Platform's OpenTelemetry export can send to one, though not in its default state. The Collector's OTLP/HTTP receiver listens on port 4318 by default, whereas the Claude API needs an endpoint that accepts protobuf encoding over HTTPS on port 443.

The team has two ways to close the gap. One is to change the receiver's settings so that it accepts HTTPS on port 443. The other is to leave the receiver alone and place a load balancer or reverse proxy in front of it. An organization admin then adds a destination (the endpoint and authentication settings) in the Claude Console, using a hostname in the URL.